**Q: If the process turns out to be in control, I assume the root-cause-capa skill in Claude for Manufacturing leaves the control chart numbers out of the report?**

It keeps them in. Whenever measurements exist, the skill requires five SPC (statistical process control) rows in its figures block of computed numbers: the centreline, the UCL (upper control limit), the LCL (lower control limit), the basis (which chart, how many points, which runs), and the run rule checked with its result. They are printed when the process was in control, when the run rule found nothing, and when the finding is thin, because "computed, no drift found" is a result. Only a run with no measured characteristic omits them, and that run says so under *checks that could not run*.